# Briefing: the credentials in the Zoom plugin's webhook example

The REST API + Webhooks server in the Zoom plugin for Claude (`anthropics/knowledge-work-plugins`) reads four environment variables. Three support outbound calls to Zoom, and one secures inbound webhook traffic.

**Outbound: `ZOOM_CLIENT_ID`, `ZOOM_CLIENT_SECRET`, `ZOOM_ACCOUNT_ID`.** The account ID goes into the query string of the token request, `https://zoom.us/oauth/token?grant_type=account_credentials&account_id=${ZOOM_ACCOUNT_ID}`. The request is a POST whose body is null. The ID and secret travel in an `Authorization: Basic` header as the base64 form of `ZOOM_CLIENT_ID:ZOOM_CLIENT_SECRET`, and the token comes back in `response.data.access_token`.

**Inbound: `ZOOM_WEBHOOK_SECRET`.** This is the key for two HMAC-SHA256 computations (keyed hashes), each output as hex.

The first answers Zoom's URL validation challenge, the `endpoint.url_validation` event, and runs before any signature check. Its input is `payload.plainToken`, and the JSON reply carries `plainToken` alongside the hash as `encryptedToken`.

The second authenticates other events by hashing a message built from a timestamp header and the request body:

```javascript
function verifyWebhookSignature(req) {
  const signature = req.headers['x-zm-signature'];
  const timestamp = req.headers['x-zm-request-timestamp'];
  const payload = `v0:${timestamp}:${JSON.stringify(req.body)}`;

  const expectedSignature = `v0=${crypto
    .createHmac('sha256', process.env.ZOOM_WEBHOOK_SECRET)
    .update(payload)
    .digest('hex')}`;

  return signature === expectedSignature;
}
```

The prefixes are easy to confuse: the hashed message starts with `v0:`, while the expected signature starts with `v0=`. When the function returns false, the server rejects the request with HTTP 401 and "Invalid signature".